**The Claude Opus 5.5 system card**

The Claude Opus 5.5 system card is Anthropic's document on two subjects: the safety evaluations for Claude Opus 5.5 and the deployment decisions for that model. Its address is https://www.anthropic.com/claude-opus-5-5-system-card, which is on the anthropic.com domain and not on platform.claude.com. The system card is a separate resource from the published system prompt, which is the prompt that Claude Opus 5.5 uses on claude.ai and the Claude apps.